**Which manifest `claude plugin validate` reads**

`claude plugin validate` in Claude Code picks the manifest according to the directory you give it. A plugin directory is checked through `.claude-plugin/plugin.json`, a marketplace directory through `.claude-plugin/marketplace.json`, and a directory holding both files has both read. Versions before v2.1.289 treated that last case as a marketplace alone. When validating a marketplace, a problem in an entry's own manifest carries the entry index as a prefix:

```text
plugins[1] plugin.json → json: ...
```